**Q: My repo has a `CLAUDE.md` and an `.mcp.json`. My understanding is that the Claude Code Base Action picks those up from the directory it runs in, just as Claude Code would. Correct?**

That's right. Running the Claude Code Base Action (`anthropics/claude-code-base-action`) in a directory is equivalent to running Claude Code in that directory. Claude reads project-level configuration from the working directory, including `.claude/`, `CLAUDE.md` and `.mcp.json`, among other files. The action's own setup steps run from that directory as well. This matters for security: the base action enforces no trust boundaries itself, so the caller must ensure the working directory, with its configuration files, is trusted.